A graduate student named Tomás is wiring Claude into a literature search script in Python with LangChain. He has invented his own notation for tool requests, a line that starts with "CALL:", and is writing string matching to pick it out.

There is a format he can adopt instead. The Claude Cookbook tutorial "Claude RAG agents with LangChain v1" (March 14, 2024, `langchain` 0.1.11, code set to `claude-opus-5-5`) states that Anthropic models have been trained to use XML tags. When using a tool, it says, they write the tool's name in one tag and its input in the next:

```
<tool>{tool name}</tool>
<tool_input>{tool input}</tool_input>
```

A request to the tutorial's paper search tool therefore has `arxiv_search` inside `<tool>` and a query such as `llama 2` inside `<tool_input>`. LangChain's XML agent is built around this format, so Tomás can use it in place of his own notation.